**Adding a connector to an app that already has users**

A product signs people in with Claude through a live OAuth app, and its developer now prepares that app for beta connector sign-up. One edit deserves care, because it may trigger a review during which sign-in could be restricted to test users. The edit is unnecessary if a registered address already leads to the authorization server. If none does, it means entering a new redirect URI under **Settings** and saving with **Save changes**.